**Q: My rule of thumb is to leave effort at the default and forget about it. Does that hold for every Claude Sonnet 5.5 workload?**

It holds as a starting point only for work that is neither agentic nor latency-sensitive. Effort sets how much Claude Sonnet 5.5 thinks, and its default on the Claude API is `high`. Other workloads start elsewhere:

- Well-specified agentic coding and multistep tool use: `medium`.
- Harder or longer agentic tasks: `high`.
- Chat and other latency-sensitive work: `medium` or `low`, since higher effort makes the user wait longer before the reply begins.

Treat each of these as a first setting to test, and raise the level if quality calls for it.